A Claude Code background session that started with none of one marketplace's skills, agents, hooks, or MCP servers, and lacked them until it ended, could be the result of timing in releases before v2.1.251. It happened when a different Claude Code process was refreshing that plugin marketplace at startup, such as a sibling session doing the marketplace auto-update. Version 2.1.251 kept the marketplace's plugins available in that situation for background sessions, the terminal-free conversations shown in agent view (`claude agents`, research preview).